Tomás is a backend developer who types a lot of constants in capital letters. During setup of Claude Desktop on his Mac he enabled everything offered, and now Caps Lock starts dictation instead of giving him capitals. He still loves double-tapping Option to send Claude an error message, and he fears that fixing one key means losing the other.

Both keys belong to quick entry, which opens Claude from any app on macOS, but they are separate shortcuts. The quick access shortcut (double-tap Option by default) opens the text box, and the voice shortcut starts dictation. Either one can be turned off alone, or both together. Tomás goes to **Settings > Desktop app** (**Settings > System**, under **This computer**, in the older Settings layout), disables the shortcut in the **Voice shortcut** dropdown, and leaves **Quick access shortcut** as it is.